**We already hold a handful of domains at Muumuu Domain. Is the Claude plugin only for shopping for new ones, or can it do anything with what we own?**

It handles existing domains too. GMO Pepabo's MuuMuu Domain plugin lets you review the domains you already own at the Muumuu Domain registration service along with their expiration dates, and check the details of each. You can also view and update nameservers, the servers that answer DNS lookups for a domain, and turn auto-renewal on or off. In practice you might ask for your domains with their expiration dates, notice one that ends soon, and have auto-renewal switched on for it in the same conversation.